A team lead at a small game studio wanted a place in the project for Claude Code rules, was tired of waiting when long conversations were compacted, and was curious how much she used the tool. Claude Code 2.0.64, released December 10, 2025, touched all three points. It added support for the `.claude/rules/` directory, with details on the memory page of the Claude Code docs at code.claude.com/docs/en/memory. It made auto-compacting, the automatic compaction of a conversation, instant. It also changed `/stats` to show interesting Claude Code statistics, such as the user's favorite model, a usage graph and a usage streak. After updating to 2.0.64, she could type `/stats` to see which model was her favorite and how long her streak had run.